Some agent actions are harmless, some deserve an automated check, and some need a person's sign-off. Claude Managed Agents (beta) matches these levels with a per-tool permission policy. Server-side evaluation, which ends in the call being allowed, denied or paused for approval, is `auto`, the recommendation for most tools. Letting calls through is `always_allow`. Holding each call for your approval is `always_ask`, which takes the place of `auto` in two cases: the tool makes irreversible changes outside the sandbox, or relayed end-user text or tool-result text alone must not trigger it.